**Funny thing: I asked Claude Sonnet 5 for a fintech app UI with a very loose brief and got a look that didn't suit it. Then I said "make it clean and minimal" and now every run uses one other palette. What's happening?**

On open-ended frontend and design briefs, Claude Sonnet 5 might settle into a consistent default visual style. That house style reads well for certain briefs, but it can be a poor match for fintech, dashboards, dev tools, healthcare, or enterprise apps.

Your follow-up was a generic instruction. Lines like yours, or "don't use that color," tend to move Claude Sonnet 5 to another fixed palette instead of creating variety. Two approaches work reliably: give it a concrete alternative spec, or have it propose options before it builds.